Tone was what a greeting-card company asked to improve in its Claude-powered verse writer, and that score has now leveled off. The developer notices that cost per card and latency were only ever watched, never worked on.

A plateau on the original goal need not end an eval hill-climb, the round-by-round improvement of a Claude app against a fixed eval. The loop can offer a new target: the untried guardrail metric (one held steady while the goal moved) or perf field, such as cost or latency, with the most headroom. Another round then points the analyzer, which studies results and proposes changes, at that target, under the constraint that the tone gains do not regress.

The developer asks the company first, since it set the goal and may consider the work done. The loop stops when no metric has obvious room, or it reports the best result so far and asks.